**Is Anthropic's Law Student Plugin only for people studying for the bar?**

No. The Law Student Plugin in Anthropic's claude-for-legal GitHub repository is meant for law students from 1L through bar prep. Its stated approach is "Learning mode, not answer mode," so it asks you questions and pushes back on sloppy reasoning. The plugin covers Socratic drilling, case briefing, outline building, flashcards, IRAC essay grading, cold-call prep, writing feedback that never rewrites for you, and exam forecasting based on a professor's past exams. It is calibrated to your classes, your bar jurisdiction, and whether you want to be drilled or scaffolded.